Fine-grained streaming, switched on with `eager_input_streaming`, is a tool use option in the Claude Messages API that applies to the values of tool parameters. The setting goes on individual tools, so a request that defines several tools can enable it for one of them and leave the others alone. Without it, the API holds each key and value of a `tool_use` block's `input` until that pair is complete, which can leave gaps between streaming events while the model writes a value.